A webhook callback URL comes from the client, so an attacker could try to make an MCP (Model Context Protocol) server send requests to internal hosts, including through DNS rebinding. The defence is to check the IP against the IANA special-purpose registries at the time of delivery, open the connection to exactly that checked address with the original Host and SNI values, and refuse redirects. Allowlisting callback URLs is optional. SEP-3415, the Events extension (created 2026-10-05), groups these steps as SSRF prevention.